On a Friday afternoon, Tomasz edits his company's Claude apps gateway configuration to point at a newly published set of Bedrock content filters. He types the version as a plain number, restarts, and the gateway fails at boot.

Missing quotes are the cause. In `gateway.yaml`, the `guardrail` block under a `provider: bedrock` upstream identifies an Amazon Bedrock guardrail with two keys. The `id` key holds the guardrail ID or its full ARN. The `version` key holds a published version number or `DRAFT`. A number must be quoted, because a bare `1` fails at boot.

```yaml
upstreams:
  - provider: bedrock
    region: us-east-1
    auth: {}
    guardrail:
      id: gr-abc123      # guardrail ID or full ARN
      version: "1"       # keep the quotes
```

Tomasz changes `version: 1` to `version: "1"` and starts the gateway again. The `guardrail` block requires Claude Code v2.1.281 or later on the gateway server.